**Q: I keep hearing "generalization gap" about our Claude app's eval loop. Where would I actually see it in the `/claude-api hillclimb` report?**

Look at the per-round table. It has one row for each round of the hill-climb, holding the round, a one-line description of the change, the train score, the test score, and the guardrail columns with their ratios to baseline. Train is the set of cases read while iterating, and test is the held-out set.

Read the train and test columns side by side from the first row to the last, and you have the generalization-gap trajectory. Suppose train climbs every round while test stays flat: the two are diverging. The report should say that explicitly in words and not leave the reader to infer it from the numbers.